**Design sketch: a nightly check for unexpected workspace overrides**

*Goal.* Flag any rate limit stored on a workspace that provisioning did not plan, while still logging every limit that applies. The job uses the Claude Rate Limits API through the Python SDK, with an Admin API key in `ANTHROPIC_API_KEY`.

*Data.* The endpoint `/v1/organizations/workspaces/{workspace_id}/rate_limits` takes an optional boolean, `include_inherited`, which is `false` unless set. Turning it on returns overrides and inherited organization values together in one request. A non-boolean value produces a 400 error, so the job passes a literal `True`.

```python
import anthropic

client = anthropic.Anthropic()
planned = {"requests_per_minute", "input_tokens_per_minute"}

for entry in client.organization.workspaces.rate_limits.list(
    "wrkspc_01JwQvzr7rXLA5AGx3HKfFUJ",
    include_inherited=True,
):
    label = ", ".join(entry.models) if entry.models else entry.group.type
    for limit in entry.limits:
        unplanned = limit.source.type == "workspace" and limit.type not in planned
        print(label, limit.type, limit.value, "UNPLANNED" if unplanned else "")
```

*What the job relies on.*

- The loop fetches further pages by itself.
- `entry.models` is null for the `batch` group, so the join is guarded.
- A group is listed when it applies to the workspace and has an organization-level value, even with zero overrides. A model group applies if the workspace can access one or more of its models.
- No limiter type repeats within an entry. It is present when the organization has a value for it or the workspace overrides it, and the override is the one shown.
- The test runs per limit, because one entry can mix both kinds. Source `workspace` means a stored override; source `organization` means inherited, where `value` matches `org_limit`.